A junior developer at a logistics firm wrote a class to react to events in Zoom meetings on Windows. She filled in only the callbacks she cared about, and creating an object of the class fails:

```
Error C2259: 'MeetingServiceEventListener': cannot instantiate abstract class
Error: pure virtual function "IMeetingServiceEvent::onUserNetworkStatusChanged" has no overrider
Error: pure virtual function "IMeetingServiceEvent::onAppSignalPanelUpdated" has no overrider
```

According to the Windows build-errors guide in the Zoom plugin for Claude, a partner-built plugin in anthropics/knowledge-work-plugins, these messages mean the listener is missing implementations of pure virtual methods. Those are the methods marked with `= 0` that the Zoom Windows SDK interfaces require. The guide's solution is to implement all pure virtual methods from the SDK interface, which here is `IMeetingServiceEvent`. That includes the callbacks she has no use for. The two methods named in her log, `onUserNetworkStatusChanged` and `onAppSignalPanelUpdated`, are both on the guide's list, the second one when `WIN32` is defined.